Marisol's bakery brought in 4% less than last month but 12% more than the same month a year ago, and she can't tell whether that is good news. The growth-pulse skill in Anthropic's small-business plugin grades the two comparisons separately in its channel trend view.

Revenue versus the prior period is green when flat or growing, yellow when down 0% to 10%, and red when down more than 10%. Revenue versus the same period last year has a higher bar: green needs a rise of 10% or more, yellow runs from down 5% to up 10%, and red is down more than 5%.

Marisol's 4% monthly dip is yellow and her 12% yearly gain is green. These cutoffs are small-business defaults that the skill's thresholds file says should be tuned to the owner's actual targets.